**The gaps in a path check**

Reviewing a colleague's pull request, Jonas sees a Claude Code plugin script meant to keep file writes away from system folders. It looks reasonable, and he wants to know what it could overlook:

```bash
if [[ "$file_path" == *".."* ]]; then
  echo '{"decision": "deny", "reason": "Path traversal detected"}' >&2
  exit 2
fi

if [[ "$file_path" == "/etc/"* ]] || [[ "$file_path" == "/sys/"* ]]; then
  echo '{"decision": "deny", "reason": "System file"}' >&2
  exit 2
fi
```

The plugin-dev toolkit's hook migration guide examines this command hook, a script run for the `"Write"` matcher, and names four problems. The path patterns are hard-coded. The script doesn't understand symlinks. It misses edge cases such as `/etc` versus `/etc/`. It also gives no consideration to the content of the file being written. Jonas can raise all four in review and point to the guide's prompt-hook version as an alternative.